**Q: Can I pull from the Compliance API exactly which apps were added to or removed from our computer use allow and deny lists?**

These entries do not carry that detail. The updates `claude_computer_use_denied_apps_changed` and `claude_computer_use_allowed_apps_changed` in the activity feed (`GET /v1/compliance/activities`) give only the number of app IDs on the organization's list before and after the change. They never include the IDs themselves or what was added or removed. One app can have several IDs, so the number is not a count of apps. It can also stay the same across a change, as in this entry:

```json
{
  "type": "claude_computer_use_allowed_apps_changed",
  "current_value": 6,
  "previous_value": 6
}
```